**Get Deployment Run (Claude API beta)**

Get Deployment Run is the Claude API beta endpoint that retrieves a single deployment run. It uses the GET method, and its path ends in a placeholder, `{deployment_run_id}`, which the caller replaces with the identifier of the run in question.

```
GET /v1/deployment_runs/{deployment_run_id}
```

The path extends `/v1/deployment_runs`, which is the path of the separate List Deployment Runs endpoint, by that one extra segment.